Server-side fallback and client-side fallback are the two beta options for retrying a Claude API refusal (a request declined by a safety classifier) on another model. In the server-side form, the API performs the retry within a single request, and the developer may name only permitted models. The client-side form is for SDK users: it is one setting on the client, and every retry it makes is another request.